**Brand-new Claude Tag workspace resource, very first apply, and I get `runner_pool_restricted`. How can a first run be changing anything?**

A workspace resource's first apply clears the settings you leave out, and `environment_id` is one of them. If the workspace stores a restricted runner pool, clearing that ID is refused. The error appears whenever an apply would change or clear the pool's ID on a channel or workspace, and first applies and `settings = {}` both count.

None of that resource's changes were stored, including the unrelated ones. Set `environment_id` to the pool's `ccpool_` ID, found in the data source's `settings.environment_id`, and apply again. The Claude Tag API is a beta limited to Claude Enterprise organizations.